A first-time contributor to the Anthropic SDK for TypeScript wants to check his change against only a few sample projects, and he would rather not rebuild the package on every attempt.

The repository's ecosystem tests, which install the packed SDK into small projects, are driven by `pnpm test:ecosystem`. With no arguments it builds, packs and runs every project. Names or globs narrow the selection, `--list` prints the projects and known failures, and `--skip-build --skip-pack` reuses the tarball already at `.pack/anthropic-ai-sdk.tgz`.

```sh
pnpm test:ecosystem --list                   # list projects and known failures
pnpm test:ecosystem node-ts-esm 'browser-*'  # run projects by name or glob
pnpm test:ecosystem --skip-build --skip-pack # reuse .pack/anthropic-ai-sdk.tgz
```

He lists the projects first, then runs `node-ts-esm` by name and the browser projects through the `'browser-*'` glob.